**Q: Could someone show me a curl command for adding a project tag value? I'm not using an SDK and I'm unsure which headers I can skip.**

This call to the Claude Admin API's Add Project Tag Value endpoint adds the value `x`:

```bash
curl https://api.anthropic.com/v1/organizations/apps/project_tag_keys/$PROJECT_TAG_KEY_ID/values \
    -H 'Content-Type: application/json' \
    -H 'anthropic-version: 2026-10-21' \
    -H 'anthropic-beta: ce-project-tags-2026-10-09' \
    -H "Authorization: Bearer $ANTHROPIC_API_KEY" \
    -d '{
          "value": "x"
        }'
```

The `anthropic-version` header is optional. The `anthropic-beta` header is required, and omitting it returns `404`. Set `PROJECT_TAG_KEY_ID` to the tag key's ID, which starts with `tkey_`, and set `ANTHROPIC_API_KEY` to an organization-level Admin API key with the `write:project_tags` scope. The endpoint is in beta for eligible Claude Enterprise organizations.